A Claude Project for reviewing non-disclosure agreements uses a reference document in its knowledge and directions in its custom instructions field. In the Claude Academy example, Claude supplied both after analyzing a firm's playbook, mutual template and unacceptable terms list. The directions arrived as ready-to-paste project instructions in Markdown. The reference, spanning voice and tone, comment structure, severity definitions, standard and unacceptable terms, escalation triggers and a quality checklist, arrived as a Word document called the NDA Review Standards Guide.